**Decision guide: after prototyping traced Claude Managed Agents sessions in Python**

You have a working experiment that traces a Managed Agents session with OpenTelemetry, using the Claude SDK's spans and the Claude API's spans (both beta). Four decisions follow.

**Keep or archive the resources?** If you will use the agent and environment again, leave them alone, because archiving cannot be undone. If the experiment is finished, archive all three objects. `BETAS` is the value you pass as `betas` on these beta calls:

```python
client.beta.sessions.archive(session.id, betas=BETAS)
client.beta.agents.archive(agent.id, betas=BETAS)
client.beta.environments.archive(environment.id, betas=BETAS)
```

**How should spans reach the backend?** For SDK spans in production, choose `BatchSpanProcessor` and send them through an OpenTelemetry Collector, the vendor-neutral proxy that batches, retries, redacts and fans spans out. For API spans, register a Console telemetry destination, which is your backend's OTLP HTTPS endpoint plus its auth header. Use one destination for each backend. An organization can have up to 10.

**Metadata or full content?** Leave the SDK's `content_mode` at `metadata_only` unless your data policy says otherwise. The destination's Content mode is an independent setting, so decide it separately.

**Which spans give a session's token total?** Filter by `anthropic.session.id` and sum the `anthropic.model_request` spans, each of which is one model call with `gen_ai.usage.*` attributes. When the session uses outcomes, include the `anthropic.session.outcome_evaluation` spans too. The `anthropic.session.turn` spans contribute nothing, since they have no usage attributes.